More than 150 tools for searching, analyzing and updating hiring data in plain language: that is the count given in the Claude marketplace for a connector aimed at recruiting work. Those tools let Claude act across a team's entire recruiting workspace in Greenhouse. The product behind the figure is the official Greenhouse MCP server, listed in the marketplace under the name Greenhouse.